An engineering lead, Kofi, looks after his company's open source use and can consult an attorney. He expects the later setup questions to drift into logos and invention filings that belong to other people. In the cold-start-interview skill of the ip-legal plugin (Anthropic's claude-for-legal repository), the IP areas he chose earlier keep those questions out.

Part 5 (escalation) covers only the finding types his areas produce: clearance only if trademark is in the mix, FTO (freedom to operate) only if patent is, and OSS only if open source is. Kofi therefore answers for OSS findings alone. Part 6 (brand protection) is skipped when trademark is absent. If invention intake is added, the "patent filing strategy" field in the practice profile is skipped when patents are absent.